Usage billing on Claude Enterprise follows a different schedule depending on how the plan was bought. A self-serve plan, purchased online, pays for usage with credits bought upfront. A sales-assisted plan, purchased through Anthropic's Sales team, is billed for usage monthly in arrears, meaning after the usage has happened. On both plans the seat fee covers access only, and usage in Chat, Claude Code, and Cowork is charged separately at standard API rates.